**Architecture decision record: permission policies for the release agent**

**Status:** accepted. **Platform:** Claude Managed Agents (beta) on the Claude API, Python SDK.

**Context.** Outside contributors request releases through a web form, and the service posts their text to the session as `user.message` events. The agent toolset currently has the API default, `always_allow`, under which calls run with no check.

**Option A: `auto` on every tool.** The server would allow, deny or pause each call. The value `{"type": "auto"}` is accepted in a toolset's `default_config` (agent or MCP), in a single `configs` entry, or in a custom tool's definition. It must be set explicitly, since no toolset defaults to it in the API. Rejected as the only control: contributor text in `user.message` events counts as the operator's own intent and can lead the server to allow a call.

**Option B: `auto` plus a written condition,** such as "publish only after the build succeeds." Rejected: the server can accept a tool result as evidence that the condition is met, so a false success report can unlock the call.

**Option C: `auto` by default, `always_ask` on `bash`.** Accepted, because shell commands are what a contributor must not trigger unreviewed.

```python
tools = [
    {
        "type": "agent_toolset_20260401",
        "default_config": {"permission_policy": {"type": "auto"}},
        "configs": [{"name": "bash", "permission_policy": {"type": "always_ask"}}],
    },
]
agent = client.beta.agents.create(
    name="Release Agent", model="claude-opus-5-6", tools=tools
)
```

**Consequences.** A maintainer approves each `bash` call. The server evaluates calls to the other tools, and the ones it allows run without human review.